**Will Claude tidy up a Shopify price, say round it off, when it writes my post with the social-content-engine skill?**

It is told not to. The social-content-engine skill in Anthropic's small-business plugin lets Claude state only a price the Shopify connector actually returned, copied unchanged from the API response. Rounding it, converting it, or inferring a sale price are all ruled out. The skill's reasoning is that a wrong price in a public post is the most expensive error it can make, because once a hundred people have seen the post, the owner has no way to correct it quietly.